**Q: Could someone just show me a working command line for deleting a Plugin? I only have a terminal and the Plugin's ID.**

This curl command calls the Delete Plugin endpoint of the Claude Plugins API:

```bash
curl https://api.anthropic.com/v1/organizations/plugins/$PLUGIN_ID \
    -X DELETE \
    -H 'anthropic-version: 2026-10-21' \
    -H "Authorization: Bearer $ANTHROPIC_API_KEY"
```

Set `PLUGIN_ID` to the Plugin's ID, which starts with `plugin_`, and set `ANTHROPIC_API_KEY` to an Admin API key with the `write:plugins` scope. Keep the `anthropic-version` header, which is required here because the command omits the optional `anthropic-beta: ce-plugins-2026-09-01` header.

It works for Claude Enterprise organizations and only on Plugins in a `manual` marketplace. The deletion is permanent and includes every version of the Plugin.